One organization and no user filter: those two conditions govern a by-project listing of remote (cloud-run) sessions in the Claude Compliance API. A request that names no organization fails, and so does one that names two or that also narrows the results to particular users. Each failure is a 400 with the type `invalid_request_error`. In parameter terms, `project_ids[]` needs a single `organization_ids[]` value beside it and excludes `user_ids[]`, as in this request with placeholders for the IDs:

```text
GET /v1/compliance/apps/sessions/remote?organization_ids[]={organization_id}&project_ids[]={project_id}
```